Rafael leads a platform team. After his company tightened its Claude Code configuration, a plugin's side panel vanished, yet the plugin is still listed and its commands still work. He wonders whether the install is broken and needs redoing.

This matches what happens when a setting stops the plugin's mod, the event-handler code that runs inside Claude Code and can draw things like that panel. Two settings behave this way: `disableAllHooks`, and an organization's `allowManagedModsOnly` option. When either one stops a mod, the plugin remains installed. Its skills, commands, agents, and MCP servers continue to load. Rafael's team can keep using those parts of the plugin. It also means that anyone who wants the whole plugin gone should not count on these two settings to remove it.